An animation studio wants every service login defined in version-controlled files, so that code creates, edits and removes them all. The export went well until it reached a cloud-storage login and one for a review tool.

The export reads a Bundle's credentials with the Claude Tag API (beta, Claude Enterprise organizations only). The two outliers have `auth.type` values of `aws_sigv4` and `oauth2_authorization_code`. The API can add just four types: `bearer`, `basic`, `gcp_service_account_key` and `oauth2_jwt_bearer`. A credential of any other type has `read_only` set to `true`, which lets `GET /credentials` return it while an update or delete fails with `400` and `credential_read_only`.

The studio's files therefore record those two as reference entries that the tooling never writes. Edits and removal happen in claude.ai.